**Choosing a multimodal integration model with Claude**

The type of multimodal single-cell data determines the model. Combined RNA+ATAC data is integrated with MultiVI, whereas CITE-seq data is integrated with TotalVI. A scientist who wants Claude to walk through either workflow, tune parameters or troubleshoot can add the skill that covers both models, the scVI-Tools skill bundle, in Claude.ai or in Claude Code.